The Claude for Manufacturing `onboarding` skill forbids repeating any part of a credential that a user has pasted. It may not be quoted, placed in code formatting or included in the instruction to rotate it. Claude refers to it instead as "the token you pasted" or "the secret you pasted". Before sending, the reply is checked for any run of eight or more characters from the pasted value, and it is rewritten if such a run is found.